**Why `--resume` and `/desktop` find a session under its worktree**

After Claude moves into a worktree mid-session, `--resume` and `/desktop` locate the Claude Code session under the worktree's directory. The reason is that Claude Code records a session under its new working directory when Claude enters a worktree, matching what `/cd` does, and moves the record back again once Claude leaves. A worktree here means a separate git checkout sharing the repository's history, and this transcript relocation applies to worktrees that Claude Code created with git.